**Who starts a main agent and who starts a sub-agent**

You start the main agent yourself; a sub-agent is started by the main agent. That split in the Claude Agent SDK for Python shows up as two different calls:

```python
# called by you, to invoke the main agent
client.query()

# called by the main agent, to invoke a sub-agent
Task(subagent_type="...", prompt="...")
```

Defining the agents stays with the developer in both cases. The main agent's definition goes in `ClaudeAgentOptions`, and each sub-agent (a worker for the main agent) gets an `AgentDefinition`.